"The check is pass or fail, so how can one question score 67%?" asks an analyst reading the eval report for a tool that turns plain-English questions into SQL. The cell in front of her reads `67% (2/3)`.

The figure comes from repeated runs. In Claude Platform's hillclimb report, each test case can be run several times, and each run is called a rep. For a binary metric with `reps > 1`, a cell shows the rep-level pass rate. Here the question was attempted three times and two attempts passed:

```json
"results": {
  "baseline": [
    { "rep": 0, "scores": { "query_correct": 1 } },
    { "rep": 1, "scores": { "query_correct": 0 } },
    { "rep": 2, "scores": { "query_correct": 1 } }
  ]
}
```

Float metrics use a different format, `mean ± sd`. A graded readability score on the same question would therefore appear as an average with its standard deviation, with no fraction.